**Q: When a blocked agent asks for a rule that fits within its limits, who approves it? Can I choose?**

You choose with `review.mode` in `agentpolicy.yaml`. In the `openshell-policy` quickstart in anthropics/claude-quickstarts, the setting matters only where proposals are on, and it decides what happens to a proposed rule that is inside the ceiling, the signed limit on the agent's network access in NVIDIA OpenShell.

- `manual` records "recommend approve" and leaves the proposal for a person, who uses `openshell rule approve`.
- `auto-within-ceiling`, the demo's mode, approves it if OpenShell's own risk check also reports no findings.
- `claude`, which is experimental, sends it to a reviewer agent that may approve, reject with guidance, or escalate.